**How to build a threat model with Claude Opus**

A threat model defines what counts as a vulnerability for a given system. Anthropic's guide "Using LLMs to secure source code" (May 27, 2026) quotes one team that saw the model perform best on systems with well-documented threat models, system design docs, requirements and constraints; with a well-defined threat model, findings "were exploitable 90 percent of the time." The guide lays out this procedure.

1. **Bootstrap a draft.** Give the model what a new security engineer would receive on day one: architecture docs, wikis, entry points, git history and past vulnerabilities. Ask for a threat model that includes system context, assets, entry points and trust boundaries. Then have it cluster past bugs and list the relevant vulnerability classes. Record which vulnerabilities you do and don't care about, and why.
2. **Optionally, run an interview.** Have the model question someone who knows the system well, using Shostack's four questions: What are we building? What can go wrong? What are we doing about it? Did we do a good job? Bootstrap first so this person starts from a draft. The interview adds context that code and docs cannot supply.

Three practices apply along the way. Consider your dependencies' published security policies directly, such as vLLM's `security.md`, SQLite's "Defense Against the Dark Arts" and ImageMagick's security policy. Name what is trusted, for instance config files or authenticated clients. Keep a `THREAT_MODEL.md` in the repo and update it as code changes, so the discovery agent can read it first and skip known non-issues.

The threat-model skill that accompanies the guide covers both steps. `bootstrap` drafts from code, CVEs and git history, `interview` refines the draft with a system owner, and the resulting `THREAT_MODEL.md` is used in Discovery and Triage.